Text returned by the Claude API may end because Claude was done, or because one of the developer's own settings halted it. The response's `stop_reason` field separates these cases. A natural finish is reported as `end_turn`. Running into a custom stop sequence is reported as `stop_sequence`. Using up the configured token limit is reported as `max_tokens`, and a developer who sees that value should raise the limit or switch to streaming.